`AnthropicVertexClient`, like the C# Bedrock, Bedrock Mantle, Foundry, Google Cloud and AWS clients, determines how to authenticate when it is built and keeps those credentials. Most of these cloud platform clients use the `Authorization` header for it. Their releases that depend on v13 of the `Anthropic` package ignore an `ApiKey` or `AuthToken` set through `WithOptions`. For `AnthropicAwsClient`, using another key means building a new client with `ApiKey` in `AwsClientOptions`.